`retries_exhausted` is an idle reason that shouldn't be read as "no scripts are open" in Claude Managed Agents (beta) sessions with async tools. An `exhausted` error from outside a model request, a `session.error` whose `retry_status` has the type `exhausted`, can come as a thread starts to run again. When it comes after you answer the last call that waits on you, or after the server resumes its work on a `running` thread, the idle event has `retries_exhausted` even though scripts are open.